The prompt controls summarization style when Claude models such as Claude Opus 5.6 summarize legal documents through the Claude API. Claude can adapt to various styles, and changing the details of the prompt guides it along three lines: how verbose the summary is, how much technical terminology it includes, and whether it gives a higher-level or lower-level account of the document.